**Which thread asked? Tracing a tool call back to a run**

With many threads of a dynamic workflow run working in one Claude Managed Agents session (beta), their requests to your client land in one place, the session-level stream known as the primary thread. That covers custom tool calls, tool confirmations, and sandbox tool calls when the sandbox is self-hosted. Replying needs no routing information: send the `tool_use_id` or `custom_tool_use_id` alone. When you do want to know the origin, for a log line for example, the event names the run's thread in `session_thread_id`.